**Q: What's covered in `scverse_qc_guidelines.md`?**

The file `references/scverse_qc_guidelines.md` belongs to the single-cell-rna-qc skill in Anthropic's bio-research plugin, and the skill describes it as covering six areas of single-cell RNA-seq quality control:

- It explains each QC metric in detail and why that metric matters.
- It gives the rationale for thresholds based on MAD (median absolute deviation) and why they are better than fixed cutoffs.
- It offers guidelines for interpreting QC histograms, violin plots and scatter plots.
- It discusses species-specific considerations for gene annotations.
- It describes when and how to adjust filtering parameters.
- It addresses advanced QC considerations, such as ambient RNA correction and doublet detection.